**New to Claude Code plugins. What's a "marketplace," and do I have to add one every time I install something?**

A marketplace is a catalog of plugins, and Claude Code has to know about one before you can install from it. You need to add one only when the plugin you want isn't in Anthropic's official marketplace, such as a plugin a coworker published. Adding is a one-time step. Afterward, the marketplace's plugins appear on the **Discover** tab of `/plugin`, and you install them with `/plugin install <plugin>@<marketplace>` in a session or `claude plugin install <plugin>@<marketplace>` in your shell. The `<marketplace>` part is the name the marketplace registered under.